**Why some podcast-editing turns cost far more than others**

A podcast editor's assistant resends a long episode transcript to the Claude API with every question. Quick follow-ups are cheap, but questions asked after a coffee break cost many times more.

This is how Claude prompt caching bills. The repeated start of a request (the prefix) is stored for a limited time, and there are two durations:

| Duration | Cost to write |
| --- | --- |
| 5 minutes (default) | 1.25x the input price |
| 1 hour | 2x the input price |

A hit bills the prefix at the read price, which differs by model and is at most a tenth of the input price. A miss on either duration bills the whole prefix at the write price. The 1-hour duration therefore survives longer breaks, but each write and each miss costs more. Count the gaps between requests before choosing.